**Curious what the generated code looks like in practice. If I ask Claude Opus 5.6 which sales region earned the most and let it call my SQL tool from code, what might it write?**

With programmatic tool calling on the Claude API (code execution tool `code_execution_20260120` or later), a typical batch script is short Python like this:

```python
regions = ["West", "East", "Central", "North", "South"]
results = {}
for region in regions:
    rows = json.loads(await query_database({"sql": f"<sql for {region}>"}))
    results[region] = sum(row["revenue"] for row in rows)

# Process results programmatically
top_region = max(results.items(), key=lambda item: item[1])
print(f"Top region: {top_region[0]} with ${top_region[1]:,} in revenue")
```

Each pass awaits your `query_database` tool, parses the JSON string into rows and stores that region's revenue total in the `results` dict. After the loop, `max` compares the totals and picks the largest. The only thing printed is the winning region and its revenue, so the raw rows stay out of Claude's context.